**Worked example: following a ticket agent from message 1 to message 73**

This example traces the baseline run in the Claude Cookbook tutorial on automatic context compaction (November 24, 2025). The agent ran on `claude-sonnet-4-6` through the Anthropic Python SDK's beta tool runner, and compaction (replacing history with a summary) was not enabled.

**Start.** The history held one entry, a user message with numbered steps: fetch, classify, research, prioritize, route, draft, complete and continue. The first seven each named a tool, such as `classify_ticket()` or `mark_complete()`. Claude was told to handle tickets singly, to finish all 7 steps before taking another, and to go on fetching until an error reported an empty queue.

**Observation.** With `runner` as the object returned by `client.beta.messages.tool_runner(...)`, this loop counts the history on each turn and then prints the final answer:

```python
turn_count = 0
for message in runner:
    messages_list = list(runner._params["messages"])
    turn_count += 1
    print(f"Turn {turn_count:2d}: Messages={len(messages_list):2d}")

print(message.content[-1].text)
```

**Counts.** Turn 1 showed 1 message, turn 2 showed 3 and turn 3 showed 5. The step of two held throughout, so turn *n* had 2*n* − 1 messages. For the last turn, 2 × 37 − 1 gives 73, which matches the log.

**Finish.** After a Python `for` loop ends, `message` still refers to the last item yielded. Indexing its `content` with `-1` and reading `.text` returns Claude's closing response. In this run, that text listed the five tickets with their category, priority and team, and reported that the queue was empty.